TAMKO's plant in Columbus, Kansas, produces the polyester mat that reinforces the company's high-end roofing shingles. The process melts polyester pellets, pushes the material out as thousands of fine filaments, and lays those filaments into a sheet. A broken filament forces the line to stop and restart. CEO David Humphreys told Anthropic that during the winter of 2023 to 2024 the plant was running as many as 130 restarts a day, and he described this as the most persistent problem in the plant's history.